Gaps in the middle of a live reasoning display are normal on the Claude API. Several sentences of summary may land together, nothing follows for a moment, and another large chunk then appears. The cause is the way Claude's thinking can be delivered, in big pieces with pauses between them. Developers should plan for this bursty pattern when streaming thinking summaries, the feature enabled by `"display": "summarized"` in the `thinking` parameter.